Kenji, an engineering manager attending the StockPilot workshop, has pushed his branch and is unsure what to title his submission or what to write in its description.

The submit-solution skill in the GitHub repository anthropics/cwc-workshops settles both. Claude opens the pull request (PR) with this command:

```bash
gh pr create --title "Workshop solution — <name>" --body-file -
```

The body follows a two-part template, filled from Kenji's feedback answers, his diff and his score:

```markdown
## My decomposition

- Subagent approach: <callable_agents | spawn_subagent | inline | other>
- Final eval score: <NN>%
- Tools I dropped: <list>
- Skills I enabled: <list>

## Workshop feedback

**Hardest part:** <their answer>

**One thing I'd change:** <their answer>

**Anything else:** <free text — leave blank if nothing>
```

The first part describes his technical choices, and the second serves as the workshop feedback form. Kenji sees the body before Claude opens the PR.